Priya runs a small candle shop online and has never written an advertisement. She has a website, a spring discount she wants to promote, and a folder with her logo and colors, but no idea how to turn any of that into paid ads.

A plugin in the Claude marketplace is built for this starting point. It is called "Ads Creation & Copy - Automations.app", and its listing is at claude.com/marketplace/plugins/ads-creation-copy-automations-app. The plugin creates paid ads and writes ad copy using 12 ad creation skills.

It works from any of three inputs: a website URL, an offer, or a brand kit. Priya has something for each. She could supply her shop's URL, describe the spring discount as her offer, or provide her brand materials, and the plugin would produce ads and copy from the input she chose.